# Admin note: rolling out Claude Whiteboards in an organization

Claude Whiteboards is a beta feature that gives people a shared board for thinking through ideas with Claude. This note collects the settings and limits that affect a Team or Enterprise rollout.

## Default state

| Plan | Default |
|---|---|
| Team | On |
| Enterprise | Off until turned on in Organization settings > Artifacts |

The beta is also offered on Pro, Max, and Ultra plans. Supported platforms are web, Claude Desktop, and Claude Mobile. Claude for Teachers doesn't have it yet.

## Outside collaborators

Members add people by opening a board and clicking "Share." Guests from outside the organization join through an email invitation, which on Team and Enterprise plans works only when "Email invitations outside your organization" is on. That setting is also in Organization settings > Artifacts.

## Data controls at launch

- **HIPAA-ready configurations:** Claude Whiteboards isn't available to these organizations.
- **Zero data retention for Claude Code:** Members can use whiteboards in chat and Cowork, but zero data retention doesn't cover Claude Whiteboards. The feature isn't available in Claude Code for these organizations.

## Usage

Whiteboard work counts toward the plan's usage limits, like everything else members do with Claude.

## Checklist for Enterprise

1. Confirm whether either data-control condition applies.
2. Turn on Claude Whiteboards in Organization settings > Artifacts.
3. Decide whether to turn on email invitations for outside guests.